A patent-landscape researcher built on Claude Opus 4.6 reasons at the start of a task, then fires off search after search with no fresh reasoning about what came back. Its request sets `thinking={"type": "enabled", "budget_tokens": 10000}`.

The setting is valid but explains the symptom. Claude Opus 4.6 (`claude-opus-4-6`) on the Claude API supports two modes: legacy manual extended thinking, shown above, and adaptive thinking, in which Claude determines when and how much to think. Interleaved thinking, meaning thought between tool calls about each result, happens on this model only in adaptive mode. The beta header `interleaved-thinking-2025-05-14`, which serves manual mode on some other models, doesn't cover Claude Opus 4.6.

The fix in Python is to replace the parameter:

```python
thinking={"type": "adaptive"}
```

Thinking is off by default on Claude Opus 4.6, so the parameter has to be present. Depth is then steered by effort in place of a budget, for example `output_config: {"effort": "medium"}`.